**Approving a request while changing its command in Claude Code**

A hook can grant a Claude Code permission request and, in the same response, replace the command, for example with `npm run lint`:

```json
{"hookSpecificOutput": {"hookEventName": "PermissionRequest", "decision": {"behavior": "allow", "updatedInput": {"command": "npm run lint"}}}}
```

Placement matters here. A `PreToolUse` hook puts `updatedInput` directly under `hookSpecificOutput`, but for the `PermissionRequest` event both `behavior` and `updatedInput` go one level deeper, inside the `decision` object.